**Before a model change goes through, do I have to work out the cost of re-sending the conversation myself?**

The TypeScript Agent SDK supplies an estimate. `PreModelSwitchHookInput`, passed to the `PreModelSwitch` hook before a requested switch takes effect, has five required fields that estimate what re-sending the conversation to the new model costs. Two are numbers: `context_tokens` and `estimated_cache_write_usd`. The boolean `prompt_cache_warm` and `cache_ttl`, which is `"5m"` or `"1h"`, concern the prompt cache. The last, `pricing`, is `"configured"`, `"catalog"` or `"default"`. Treat the dollar figure as an estimate and not as a billed amount.

```typescript
function showCost(input: PreModelSwitchHookInput) {
  console.log(input.context_tokens, input.estimated_cache_write_usd);
  console.log(input.prompt_cache_warm, input.cache_ttl, input.pricing);
}
```